# Briefing a manager in four sentences, with the detail behind each

An engineer proposing self-hosted sandboxes for Claude Managed Agents often needs a short status summary. In this setup Anthropic runs the agent and a worker process on your infrastructure executes its tools. Each sentence below is safe to repeat, and the notes explain why it is worded that way.

1. **"The feature is beta whichever model we pick."** Beta status applies on every model, so changing the model on the agent does not lead to a non-beta version.

2. **"Using it requires the `managed-agents-2026-04-01` beta header."** A beta header grants access to experimental features and new model capabilities ahead of their arrival in the standard API.

3. **"We can reach it from the Claude API or from Claude Platform on AWS."** On both, the Managed Agents API provides self-hosted sandboxes with beta status for all models. On AWS the worker authenticates with AWS IAM (SigV4) or an API key generated in the AWS Console. A third option, Claude Models on Google Cloud (Anthropic managed), is also beta and requires a worker you write yourself.

4. **"Hosting the sandbox ourselves does not make it eligible for HIPAA, and it is not eligible for ZDR apart from one case."** ZDR stands for zero data retention, and the single exception is self-hosted Managed Agents under Legacy ZDR. HIPAA has no matching exception: the ineligibility spans all Managed Agents sub-features, wherever the tools execute.

A tempting shortcut such as "it runs on our servers, so the data restrictions go away" contradicts sentence 4 and should stay out of the briefing.